**Spellbook: a timeline from Anthropic's case study**

**Before large language models.** Lawyers reviewed 50-page contracts in Microsoft Word by reading every line, according to Scott Stevenson, Spellbook's CEO and co-founder. He argued that AI is really good at issue spotting while humans are not very good at it, and that no one could have built the product earlier.

**2022.** Spellbook launched.

**Early development.** The team tried fine-tuning and abandoned it in favor of what Stevenson calls "the harness that goes around the models." Much of that work deals with Word's formatting specification of over 5,000 pages, because, he said, lawyers won't use a product that messes up their formatting.

**Opus 4.6.** Senior Engineer Jordan Weir called this release "absolutely groundbreaking." Spellbook moved its review surface to it from Sonnet 4.6 after customers said, in effect, that they had to run a review three or four times to find everything. One Spellbook check targets this problem by running an identical review, with the same prompt and contract, ten times in a row and scoring how consistently issues get flagged.

**Claude Fable 5.** Weir said Fable "calls out more important issues," does so far more consistently than any of the Opus models, and reaches its first issue sooner.

**At the time of the case study.** Spellbook had 5,000 customers across 80 countries, including law firms and in-house teams at companies like LG, Dropbox, and eBay. Its Claude-powered agents drafted and reviewed contracts in Word and compared terms against the market, often pulling a contract from email, Slack, or Salesforce and drafting redlines before a lawyer opened it. Monthly volume stood at about 530,000 contracts reviewed and more than 700,000 chat messages from practicing lawyers.